**Who turns on file checkpointing: the SDK or you**

In a Claude Agent SDK program, you set `enable_file_checkpointing=True` (Python) or `enableFileCheckpointing: true` (TypeScript) and the SDK enables file checkpointing, the feature that tracks an agent's file changes so you can restore them. Running the Claude Code CLI yourself with `claude -p` is different, because turning the feature on becomes your job. You do that through an environment variable named `CLAUDE_CODE_ENABLE_SDK_FILE_CHECKPOINTING`, for example with the value `true`.

```bash
CLAUDE_CODE_ENABLE_SDK_FILE_CHECKPOINTING=true claude -p --resume <session-id> --rewind-files <checkpoint-uuid>
```